**Describing a model that can't be forced to call a tool**

When a model doesn't accept requests that force it to call one tool, an operator can tell a self-hosted Claude Managed Agents server never to send them. Such requests arise in just one situation: running a `web_search` or `web_fetch` call. Writing `forced_tool_choice_supported: false` in the model's `models.settings` entry ends all tool forcing on that model. Acceptance of `inference_geo` is a different question, answered by the field `inference_geo_supported`.